**Can someone walk a beginner through the `usage` numbers on a credited retry?**

Take a case where 100,000 tokens of a conversation were read from the first model's cache, the request was refused, and the retry on another model sent the refusal's token under the Claude Messages API's fallback credit beta (`fallback-credit-2026-07-01`):

```json
{
  "usage": {
    "input_tokens": 32,
    "cache_creation_input_tokens": 0,
    "cache_read_input_tokens": 100000,
    "output_tokens": 264,
    "fallback_credit": { "status": { "type": "redeemed" } }
  }
}
```

The status `redeemed` confirms that the credit applied. All 100,000 credited tokens are counted as cache reads, and the cache-write counter, `cache_creation_input_tokens`, shows 0. The 32 input tokens and 264 output tokens fall outside the credit and are billed as usual. These figures are one sample, and yours will follow your own prompt and answer.